Claude Fable 5.2, Claude Fable 5.1 and Claude Fable 5 are the Fable models that Enterprise Frontier Safeguards (EFS) for customer traffic supports on the Claude API and on Claude Models on Google Cloud (Anthropic managed). Support is in beta through the Messages API. With EFS for customer traffic, a company serving Claude to its own customers lets eligible ones use these models while the company or the customer holds the bucket for safety data.